**I'm fairly new to contract storage, so let me check that I have this right: the storage-optimizer skill in Solidity Workbench packs struct fields together, and it turns to quantizing when packing isn't enough?**

You have it right. According to its Claude marketplace listing, the Solidity Workbench plugin includes a skill named storage-optimizer that reduces the storage a Solidity contract pays for. One technique is packing, which means fitting a struct's fields into fewer 256-bit slots. Another is quantizing uint256 values, and for that the skill uses uint-quantization-lib. The listing puts a condition on quantizing: it applies "where exact packing is not enough." The plugin's overall description also says that freed slots are reused, which is a further way its Solidity Storage Optimizer cuts storage cost.